An orchestrator, meaning a frontier Claude model that hands subtasks to cheaper worker models, is a poor fit for two shapes of work: a single chain of dependent steps, and work that fits in one context with no long cost tail. For those shapes, running the orchestrator's own model alone at lower effort came out ahead in every case Anthropic measured on earlier models, namely the harder BrowseComp set and DeepWideSearch. Independent external work reports the same pattern.